**Delivering the Salesforce marketplace through MDM or a bootstrap server**

Organizations that configure Claude Desktop with MDM or a bootstrap server add the Salesforce plugin marketplace as a JSON object with three fields. The fields name GitHub as the origin, identify Salesforce's repository and select the `claude-prod-ga` ref:

```json
{
  "source": "github",
  "repo": "salesforce/salesforce-skills",
  "ref": "claude-prod-ga"
}
```

In the managed configuration or bootstrap response, this object is placed in the `allowedPluginMarketplaces` key.